Claude Platform's Usage and Cost Analytics API exposes usage endpoints and cost endpoints whose queries work with dimensions and filters. Calls use a beta header. Queries are bounded by limits on the date range and on time buckets. The credentials are documented separately for each organization type and platform, so the right ones depend on the caller's setup. For anyone on the legacy reports, a migration table maps those reports to this API.